Attention's engineers said that working with Claude changed how they spent their time. They spent significantly less of it writing code to clean up AI outputs and more of it building new features for the company's AI sales platform. Anthropic's case study attributes the shift to Claude's steerability and to how well it handled complex instructions. Attention had integrated Claude Haiku, Sonnet and Opus, and the case study describes the effect as a direct impact on its development velocity.